# Post-incident review: an export that waited on `Try again later.`

**Summary.** Our Compliance API export of local sessions (sessions run on users' machines) stalled on a single session and never reached the rest of its queue.

**What happened.** The messages endpoint answered one session with the retention overrides 503. The exporter treated every 503 as brief, so it looped on the same request until the job timed out.

**Why it was wrong.** The message ended in `Try again later.`, and that condition can persist for an extended period. Retrying in place suits the two bodies ending in `Try again shortly.`, index unavailable and captured content unavailable. For those, exponential backoff with the same `page` cursor is right, since the failed request delivered no data.

**Changes made.**

1. On retrieve or messages, a retention overrides 503 now puts the session ID on a deferred list. The export carries on with the remaining sessions, and a later run retries the deferred one, beginning its messages walk without `page`.
2. On the list endpoint, the exporter shrinks the `created_at` window until the call succeeds and records the omitted range for a separate export on a later run. We considered the other valid option, restarting the listing later without `page`, and chose narrowing so that most sessions arrive on schedule.
3. Each failure is stored with its `request-id` response header. A condition that returns across runs is sent to our Anthropic representative with that value. Captured content failures caused by a customer-managed encryption key are held back while the key is unusable.
4. The alert links to status.anthropic.com so that the responder can rule out a service-wide incident.